**Scoping a preserved-thinking audit on the Claude API**

On Claude models with preserved thinking, such as Claude Fable 5.2, a replayed `thinking` block is valid only if the request still matches the conversation that produced it. The comparison covers the `system` prompt, the `tools` array and the `messages` array. Models without preserved thinking do not run it. An audit therefore looks for any code that can alter one of those three parts between two requests of the same conversation.

The request builder is the first place to read, but edits can also come from:

- compaction or truncation of long histories
- injection of reminders or context
- media handling
- persistence and resume, meaning anything that re-reads a conversation from a store and renders it again
- process restarts and deploys
- a plugin or MCP server connecting
- sub-agent transcripts
- switching models

The audit is also divided by traffic class. An interactive chat path and a background agent loop count as two harnesses even when they share one API key. Each class gets its own break profile, its own fixes and its own validation.

Measurement comes before any change. A prefix break is a point where the content ahead of a thinking block no longer matches what the block recorded. The baseline consists of two numbers taken from the same test slice: the share of conversations containing at least one prefix break, and the turn at which each of them first breaks. If the project has an eval score for the current harness, record it too, but treat it as a clean baseline only when those eval runs received no 400s from the check.